A graduate student studying a database wire protocol reads an audit claiming a message arrives too early. He asks: too early according to what, and where in the code?

The completion checklist of the Early Reachability Audit, stage 2 of the Claude Security plugin's attack-surface-analysis skill, requires both answers. Authentication boundary locations, the points where a peer's identity is established, must be recorded with file:line, and so must the implemented state machine. Every required ordering, meaning the rule for when a message is permitted, must be recorded with its spec section, remembered quote or intent source. Each one also carries one of four labels: spec-verified, spec-recalled, code-reconstructed or unconstrained. The student can follow the file:line references into the code and read the label to see what basis each ordering rule rests on.